**Incident review: follow-up messages failed after a fallback**

**What users saw.** A chat application on the Claude API used server-side fallback, the beta feature in which the API hands a refused request to another model. Some conversations worked for several turns and then failed on every later message.

**The error.** Each failure was a 400 `invalid_request_error` matching this template, where `{i}` and `{j}` locate a message and a content block:

```text
messages.{i}.content.{j}: Input tag 'fallback' found using 'type' does not match any of the expected tags: {tags}
```

This message means that the conversation history holds a `fallback` block while the request itself has no `server-side-fallback` beta.

**Investigation.** The engineers pulled the last successful response in a failing conversation. Its `usage.iterations` field, which lists every model that ran in the order they ran, showed two models. The `fallback` block in that response gave the category of the refusal. The application had stored the response, block included, as history.

**Cause.** Follow-up messages were sent by a second worker that never set the beta. Conversations with no `fallback` block in their history passed through that worker unharmed, which is why the fault looked intermittent.

**Fix.** Both workers now send `server-side-fallback-2026-07-01`. Once a history contains a `fallback` block, every request of that conversation needs the beta, or the API rejects the block.

**Follow-up.** The application now logs the request ID and the response's `stop_details` for fallback turns. Those are the two items to send support when asking for help with a server-side fallback problem, and the team had kept neither.